Reducing noise in automated workflows is the reason that, in v1 of Claude Code Action, a run started by a `prompt` input (automation mode) deliberately posts no tracking comment by default. Runs that answer @claude mentions without a `prompt` (interactive mode) do post tracking comments, which carry progress indicators. A workflow that runs from a prompt and still needs progress tracking can add this input parameter to its Claude Code Action step:

```yaml
track_progress: true
```